The litigation-legal plugin in Anthropic's Claude for Legal includes five commands for case work. `/litigation-legal:claim-chart` builds an element chart for a patent or a civil cause of action. `/litigation-legal:chronology` builds or updates a chronology from sources and uploads. `/litigation-legal:deposition-prep` writes a deposition outline tied to case theory. `/litigation-legal:privilege-log-review` makes a first-pass review of a privilege log, with flags. `/litigation-legal:brief-section-drafter` drafts a section of a brief in house style. Every output is a draft for attorney review.